`autoContinueAtUsageLimit` is the Claude Code setting behind automatic continue, which resumes a task after a claude.ai usage limit resets (v2.1.234 or later, on by default in interactive sessions with a claude.ai subscription). Set it to `false` in your user settings to turn the behavior off, or switch off **Continue automatically at usage limit** in `/config`. A one-line form also works, including with `-p`:

```text
/config autoContinueAtUsageLimit=false
```

The `key=value` form can't turn the setting back on, because it grants unattended execution.